**`_meta.ui.visibility` on a global entry point tool**

`_meta.ui.visibility` affects whether Claude can call a connector's tool. For a tool marked as a global entry point, the mark that lets people open an MCP App from Claude's Artifacts page, the field must either be omitted or contain `model`. Otherwise the tool isn't visible to Claude and the app isn't listed. Check the field in the server's `tools/list` result. This `_meta` meets the condition by leaving `visibility` out:

```json
"_meta": {
  "ui": { "resourceUri": "ui://example/home" },
  "openai/ui": { "entrypoints": [{ "type": "global" }] }
}
```